**Scoring finished on v2 of my Claude app's eval loop and it was a regression. Do I still have bookkeeping to do?**

Yes. Every scored round of an eval hill-climb (`/claude-api hillclimb`) gets recorded, whether it improved things or not.

In `_state.json`, the loop's state file, update the round number. Change `best` only if this round's test score beats it, so after a regression `best` stays as it was.

In `narrative.md`, make two updates. Bring the status table at the top current with the new round's row, then rewrite the short summary paragraph below it. That paragraph covers all the changes so far and says which variant is currently winning and why. Report the round's score only after every case has landed.